**The `page` parameter of List Skills (Claude API)**

`page` is an optional string query parameter of the Claude API's List Skills endpoint, `GET /v1/skills`. It carries a pagination token that selects a specific page of results. Its value comes from the `next_page` field of the previous response: passing that value returns the next page. In this example, the shell variable `NEXT_PAGE` holds the token copied from the prior response.

```bash
curl "https://api.anthropic.com/v1/skills?page=$NEXT_PAGE" \
    -H 'anthropic-version: 2026-10-21' \
    -H "Authorization: Bearer $ANTHROPIC_API_KEY"
```